"Model Context Protocol: Advanced Topics" is a course offered by Claude Academy at academy.claude.com. Its subject is the Model Context Protocol, abbreviated MCP. The course runs to 11 lessons, and those lessons are arranged under three section headings. In order, the headings are "Core MCP features", "Transports and communication", and "Assessment and next steps".